### The `mcp runtime arm` debug line

`mcp runtime arm` is the text to search for in a Claude Code debug log to learn whether a session runs in compatibility mode. That mode, which `MCP_SDK_GENERATION=v1` turns on in v2.1.323 or later, uses the earlier Model Context Protocol (MCP) handshake and weaker sign-in checks. Start a session that has an MCP server with this command:

```
claude --debug-file /tmp/claude-debug.log
```

Then find the line in `/tmp/claude-debug.log`. It ends with `(source: env_v1_compat)` when compatibility mode is on.